One fund in a client's account won't match anything on the analytics platform, and the advisor running the review types, "Just pick something similar and keep going." The portfolio-rebalance-review skill in Anthropic's Claude for Financial Advisors plugin tells Claude not to make that pick.

The rule is called "No stand-in holdings", and it has two parts. First, no portfolio is saved to the analytics platform on positions the advisor didn't supply. Second, a proxy, meaning a substitute security for a position that wouldn't resolve, is never Claude's own pick.

The skill anticipates this exact request: "being asked to choose one is not the advisor naming it." Handing the choice to Claude therefore doesn't satisfy the rule. If the advisor wants a proxy used for the unresolved fund, the advisor has to name it.